An organization on Claude Team or Claude Enterprise controls two things about the outside systems Claude connects to: which connectors are on, and what each one is allowed to do. Limits on a connector's actions can be set for the whole organization on either plan. For the choice of connectors, the approach Anthropic recommends to nonprofits is to settle a list for the first day and add nothing beyond it. Connectors are managed under Organization settings > Connectors.